After a rebrand, an IT administrator at a furniture maker must make company mail go out from the new web address, confirm that the address is properly set up, and retire the old one.

Sender domains are managed through the Resend connector for Claude. It can create, list, get, update, remove and verify sender domains. It can also configure a domain's tracking, its TLS, and its sending/receiving capabilities. Separately, the connector can create and verify domain claims. The administrator asks his AI agent to create the new domain, verify it, and configure tracking, TLS and whether it sends and receives. Once the move is finished, he asks for the old domain to be removed. Two of the Resend tools in this area are `create-domain` and `create-domain-claim`.